An online shop gives its support agent a refund function that runs on the shop's own Java server. The handler executes every request the moment it arrives, so refunds go out that should have waited for approval or been blocked.

In Claude Managed Agents, such a function is a custom tool: the agent emits an `agent.custom_tool_use` event, the application runs the code and sends back a result. Before running anything, the handler must read the event's `evaluated_permission`.

A value of `ask` means the call must be confirmed before the tool runs. A value of `deny` means the application neither runs the tool nor answers the call, so no result is sent for it. The check belongs at the top of the handler, ahead of the refund logic and ahead of sending a `BetaManagedAgentsUserCustomToolResultEventParams` event through the Anthropic Java SDK's beta sessions API.